**Generic signature error from a misplaced TXT record**

A generic signature error when logging in to the official MCP (Model Context Protocol) Registry, which is in preview, can come from a TXT record published at `_mcp-auth.example.com` or `_mcp-registry.example.com`. Selector subdomains like these follow the DKIM convention, and the registry does not see records there. It expects the SPF convention, with the record directly on the apex, `example.com`. The value carries the public half of a key pair, as `v=MCPv1; k=ed25519; p=${PUBLIC_KEY}` or `v=MCPv1; k=ecdsap384; p=${PUBLIC_KEY}`. This apex rule belongs to DNS authentication, one of the registry's domain-based methods.